To find the persistent memory containers created within a certain period in Claude Managed Agents (beta), a developer bounds the listing with `created_at_gte` and `created_at_lte`. To bring archived ones into the listing, the filter is `include_archived`. These containers are memory stores, which are scoped to a workspace and survive across sessions, and all three filters belong to the ListMemoryStores operation, shown below. Requests to it need the `anthropic-beta` value `agent-memory-2026-07-22`.

```http
GET /v1/memory_stores
```